**The `managed-agents-2026-04-01` beta header**

`managed-agents-2026-04-01` is the beta header for Claude Managed Agents, and it applies to session operations: retrieving, listing, updating, archiving and deleting a session that has already been created. These operations are in beta on four platforms, namely the Claude API, Amazon Bedrock, Claude Platform on AWS, and Claude Models on Google Cloud (Anthropic managed). Creating a session and sending it work come before these operations, which all act on a session that exists.